**Years of habit tell me that enabling thinking means Claude always reasons before its first tool call. Still true?**

That holds only for extended thinking, which is deprecated. In the Claude API, what comes ahead of the first call in a tool loop depends on the thinking type:

| Thinking type | Ahead of the first tool call |
| --- | --- |
| Extended (deprecated) | Thinking always appears |
| Adaptive | Thinking appears when the request calls for it |
| `"between_tools"` | No reasoning |
| `"disabled"` | No thinking |

Under adaptive thinking, a first response can therefore contain a tool call with no thinking block before it. Code written in the extended thinking days that assumes the block is always present should treat it as optional.